**Finding the token and the finished output after a pause**

Continuing a paused Claude API turn takes two pieces of the paused response: the blocks that Claude finished and the token for the next request. With Resumable Messages, a beta feature, the finished blocks are in `content`. The token is nested under `stop_details`, in `resumption`, beside a `type` of `available`. This excerpt shows a turn that completed a `thinking` block and then hit `max_tokens`:

```json
{
  "content": [{ "type": "thinking", "thinking": "", "signature": "EqQBCgIYAhIM..." }],
  "stop_reason": "max_tokens",
  "stop_details": {
    "type": "max_tokens",
    "resumption": { "type": "available", "token": "Er0BCkYIBxgC..." }
  }
}
```